Quick entry, the Claude Desktop feature that opens Claude from any app on a Mac, is available to all Claude users. That covers the Free, Pro, Max, Ultra, Team and Enterprise plans. What limits access is the platform: the user must be running Claude Desktop on macOS 12 or later, since the Windows version of Claude Desktop does not include quick entry.